Connected over SSH to a build server, a developer kicks off an agent that upgrades dependencies across her company's repositories. She wants to follow along without leaving the shell, and her stopgap is a loop that fetches the session every few seconds and prints its status.

A status alone tells her little, and in Claude Managed Agents errors surface as `session.error` events in the stream, not as a status value. The `ant` CLI can show the events live in the terminal:

```sh
ant beta:sessions:events stream --session-id "$SID" --format yaml
```

`$SID` holds the session's ID, and `--format yaml` sets the output format. Note the command group: streaming is under `beta:sessions:events`, while `retrieve` and `list` are under `beta:sessions`. When a browser is within reach, the session's live trace view in the Anthropic Console also shows tool calls and messages in real time.